`strtab` is a string table found only in the data embedded in a hillclimb `report.html` (Claude Platform eval report tooling). It never appears in `state.json`. Strings of 1 KB or more that repeat across transcripts are stored in it once, and each occurrence becomes a reference of the form `"\u0001S:<key>"`. The script `hc-adapt.js` resolves those references at load.

```ts
strtab?: { [key]: string }
```